**Q: If I only want to swap my logo in Anthropic's Small Business plugin, I assume Claude looks at what it already has on file before asking me anything. Right?**

Yes. The plugin's brand-style skill tells Claude to begin by reading the `## Business context` block, where the business's settings are stored. If Brand colors, Logo or Output preference are there, Claude plays them back in plain words first. The skill's example is: "Right now your pages use a deep green and cream with your leaf logo, and you get visual pages. What's changing?" The point is that an owner updating one thing should not have to re-answer the rest. When nothing is stored yet, which means a first run and usually happens inside the `smb-onboard` setup skill, Claude skips the playback and goes straight to capturing the brand.